**Post-incident note: realm tests that ran while agents were working**

*This is an illustrative case for teams that use Keycloak as the authorization server for workload authorization grants from a self-hosted Claude Managed Agents deployment.*

**What happened.** After an upgrade, an administrator correctly decided to rerun the tests of the `tickets` realm. These tests change a setting temporarily, have a test agent call a tool, and read the session's deployment log. The administrator changed the **Custom audience mapping** value in the middle of a working day, and ordinary agents stopped along with the test agent.

**Why it happened.** Only the role removal test, which edits the test agent's own user, is free of this risk. Each of the other test changes can stop any agent. Tests after an upgrade therefore belong in a period when no agent works.

**A second finding.** The administrator restored the value and repeated the call, as the procedure demands after every undo. That call must succeed, but the log showed an `answer` of `invalid_grant`. When a call that ought to work gets `invalid_grant` or `invalid_client`, the clocks are one possible cause. Here, Keycloak and the deployment's servers were 45 seconds apart, and the difference has to stay under 30 seconds.

**Actions.**

1. Correct the clocks, then run all of the tests again. After a failed test, fix that check and repeat the whole set, not only the one that failed.
2. Schedule the full rerun after any upgrade for a time with no working agents.
3. After a change to roles, repeat the role removal test.
4. Confirm after each undo that the same call works again.